Before storing team scores in files, the maker of a pub-quiz hosting app wants proof that something written in one call can be read in the next, without resending the conversation.

Container reuse in the Claude API's code execution tool passes that test. A request without `container` starts a new sandboxed container, and a second request that passes its ID finds the same files. In the Python SDK:

```python
client = anthropic.Anthropic()
tools = [{"type": "code_execution_20250825", "name": "code_execution"}]

response1 = client.messages.create(
    model="claude-opus-5-6",
    max_tokens=4096,
    messages=[{"role": "user", "content": "Write a file with a random number and save it to '/tmp/number.txt'"}],
    tools=tools,
)

response2 = client.messages.create(
    container=response1.container.id,
    model="claude-opus-5-6",
    max_tokens=4096,
    messages=[{"role": "user", "content": "Read the number from '/tmp/number.txt' and calculate its square"}],
    tools=tools,
)
print(response2.to_json())
```

The second `messages` list holds only the new user message, so the number can come only from the file. Reuse works within 30 days of the container's creation.